**Securing an MCP server that runs as a local process**

When a Claude Code plugin launches a Model Context Protocol (MCP) server on the local machine, four precautions are recommended. File system access should be restricted, and access to environment variables should be limited. The paths of commands should be validated, and commands supplied by a user should not be executed. Servers of this kind are called stdio servers because their messages pass over standard input and output. The precautions appear under "Stdio Security" in `server-types.md`, a reference in the mcp-integration skill of the plugin-dev toolkit.